Marisol maintains a help bot for a bicycle retailer. Her pipeline turns each shopper question into an embedding, a numeric representation of text, and sends Claude the closest articles from a vector database. The matches are often on the right topic but miss the point, such as a general brake article for a question about squeaking after rain.

Her setup is retrieval augmented generation (RAG), and the Claude Cookbook guide "Retrieval augmented generation" (published July 2, 2024) addresses this gap at Level 3 with a reranking step. After vector search returns its documents, Claude reassesses and reorders them, drawing on its understanding of the context and nuances of both the query and the documents. The aim is more relevant context for the answer. In the guide's Python code, a function named `rerank_results` does the reordering with `claude-haiku-5-5` through the Claude API.